A solar-panel quoting agent on Claude Sonnet 5.5 calls tools for roof measurements and prices. For large commercial jobs the developer raises effort to `xhigh`, and the Claude API sends back a 400 `invalid_request_error` claiming that the level "is not supported when thinking is disabled on this model". A search of the codebase finds no `"disabled"` value, only this:

```json
{
  "model": "claude-sonnet-5-5",
  "thinking": {"type": "between_tools"},
  "output_config": {"effort": "xhigh"}
}
```

The `"between_tools"` type is how Claude Sonnet 5.5 turns thinking off: the model does not think before responding, and its short updates between tool calls come back as `thinking` blocks. The phrase "thinking is disabled" in the effort errors covers this type too, so `xhigh` and `max` are both refused with it.

The agent can lower effort to `high`, or use adaptive thinking by omitting `thinking` or sending `{"type": "adaptive"}`.